**Q: Isn't an AI tool the same as any other business software when it comes to privacy? I never thought twice about the other programs I use.**

Not quite, because AI brings new privacy considerations. Some AI tools use your inputs to train future models, so the business information you enter may be used for more than answering your request. This is true of some tools and not all, which is why Claude Academy's AI Fluency for Small Businesses course teaches owners to evaluate AI tools on their data handling policies. Before sharing something like a sales report or inventory list with a tool, read its policy and find out whether it uses inputs for training.